Periodic window polling consumes the Activity Feed of Anthropic's Compliance API one time range at a time. Every run sets a lower bound with `created_at.gte` and an upper bound with `created_at.lt`, the latter at least 1 minute in the past. The pattern is a fit when the pipeline follows a fixed schedule, stateless workers are preferred and replayed or overlapping windows are tolerable. A one-hour window in cURL:

```bash
curl --fail-with-body -sS -G \
  "https://api.anthropic.com/v1/compliance/activities" \
  -H "x-api-key: $ANTHROPIC_COMPLIANCE_ACCESS_KEY" \
  -H "anthropic-version: 2026-10-21" \
  --data-urlencode "created_at.gte=2026-04-20T07:00:00Z" \
  --data-urlencode "created_at.lt=2026-04-20T08:00:00Z" \
  --data-urlencode "limit=5000"
```